**Q: Honestly, risk analysis feels like time away from the bench. Why does Anthropic's bio-research plugin make such a point of it?**

The plugin's risk assessment skill claims that "Spending time on risk analysis is the most valuable investment a scientist can make." Its reasoning is that a well-understood risk profile pays off whichever way the analysis comes out. You either move forward with confidence or pivot with clarity, and the skill counts both as valuable outcomes. It also says that a rigorous assessment dramatically improves the likelihood of success by helping you avoid years of work on projects whose obstacles are insurmountable.